**Q: I always upgrade to the latest SDK and newest model before starting a tutorial. Any reason not to do that for Claude Academy's "Claude with Google Cloud's Vertex AI" course?**

Yes, this course is a case where upgrading works against you. It asks you to keep one model and one package version range from start to finish: the model `claude-haiku-4-5@20251001` and an Anthropic Python SDK release below version 1. Newer models and package versions reject settings that later lessons teach, such as temperature and prefilled assistant messages.

Install the pinned package in your Jupyter notebook:

```bash
%pip install "anthropic[vertex]<1"
```

Then set the model once and reuse it:

```python
model = "claude-haiku-4-5@20251001"
```